A request for money that is printed before a multiple-choice `AskUserQuestion` call goes unanswered. For paid latency measurements on the Claude API, the sequence that works is findings, then the restriction questions, then the user's answers, and only then the request to approve the runs. By that point the price can reflect what the user chose, and the request closes the turn. `/claude-api latency-optimize` orders its spend approval this way.